The scope of Inference hooks, which let a Claude Enterprise organization's AI security server allow or deny governed requests before the model runs, has firm edges. Claude Platform organizations, meaning those that get API access through the Platform, fall outside it. Amazon Bedrock and Google Cloud don't offer the feature either. A team that reaches Claude by any of these three routes can't place a hook in front of those requests.